An operations manager at a travel company, Sofia, must report what the customer-support project spent on the Claude API in June, apart from the other projects in the organization. That project runs in its own Workspace.

The Claude Console's Cost page at platform.claude.com/cost takes three selections:

1. Choose a Workspace, or select "All Workspaces".
2. Choose a model, or select "All Models".
3. Select a month.

The chart, the token cost, and the tool use costs update to match. Sofia chooses the support Workspace, keeps "All Models" so that nothing is left out, and selects June. To compare against the whole organization, she switches the first selector to "All Workspaces". Opening the page requires the Developer, Billing, or Admin role.